Noor's monitoring script at an online retailer logs only "400" when its request for the environment list fails. She has been treating every such failure alike, and the log gives her on-call colleagues nothing to distinguish one from another.

The response body holds more detail. On the Claude API's beta List Environments endpoint, `GET /v1/environments`, two specific error codes can arrive with HTTP status 400:

- `claude_code_key_creator_not_member`
- `organization_on_hold`

Since both share the same status, the status alone can't separate them. The code is the value of `error.details.error_code` in the response body, so Noor's script should read that field and write it to the log next to the status. She should also keep a fallback branch, because this method, like any other in the Claude API, can return the general HTTP errors too.